**Do `CLAUDE.md` and skills load from every repository in a self-hosted session?**

*I learned that at most one repo's settings file applies in a multi-repo session. Does the same limit hit `CLAUDE.md` and skills?*

No, those follow different rules. In Claude Code self-hosted environments (public beta on Team and Enterprise plans), the runner passes every repository to Claude Code as an additional directory. Each repository's `CLAUDE.md` loads wherever the session starts.

Each repository's skills load as well, except in a project thread, where no repository's skills load and a needed skill has to go in the runner image. PR Steward sessions are a separate exception: Claude Code loads no `CLAUDE.md` from the runner for them, and PR Steward reads the repository's instruction files from its default branch.